Funnel diagnosis, experiments and reporting are three of the areas that one Claude marketplace plugin addresses with Microsoft Clarity Agent Skills. The same set of 14 skills also handles rage and dead clicks, segmentation, mobile UX, privacy, accessibility, planning for session reviews, comparison with GA4, conversion optimization (CRO), and click and scroll heatmaps read in aggregate. That plugin is Microsoft Clarity Skills - Automations.app.